**Setting Claude Desktop 3P keys without MDM or a bootstrap server**

Configuration keys that an MDM profile or a bootstrap server would deliver to Claude Desktop 3P can be set in a browser instead, with some limitations specific to this method. Open **Organization settings > Desktop 3P** and you find them divided among **Connection**, **Capabilities**, **Connectors**, **Telemetry & updates**, **Limits**, **Appearance**, and **Plugins**. Those pages make up the settings area of the Enterprise Admin Console, which Anthropic hosts.